After two law offices declined her modest injury claim, a warehouse worker asked her cousin, a law student, why a lawyer would turn down paying work. The student's answer came from Anthropic's case study on Eve Legal, an AI platform for plaintiff-side law firms. Most plaintiff firms don't work on retainer. They typically take cases on contingency, which means they get paid only when a case settles. Every hour of manual casework is therefore an hour the firm absorbs itself until there is an outcome. According to the case study, that labor puts a hard ceiling on how many cases a firm can take, and cases that don't justify the hours often go unrepresented. Eve's CEO Jay Madheswaran said the company was started to take on that heavy manual labor.